**`anthropic` gem names are looked up, not guessed**

`anthropic` is the gem that gives Ruby programs access to Claude Managed Agents. Its class, method, namespace and field names cannot be reliably inferred from cURL request shapes or from the SDK of another language; `system_:` with its trailing underscore is one example of a Ruby-specific spelling. The Ruby SDK repository or the relevant docs page is the reference for any unfamiliar binding.

```bash
gem install anthropic
```

```ruby
require "anthropic"
```